Turning Claude's pre-response reasoning off in Claude Code isn't possible on the Fable models, Haiku 5.5, Opus 5.5 and later, or Sonnet 5.5 and later. On models that allow it, choose by scope. For just this session, press `Alt+T` (Windows and Linux) or `Option+T` (macOS). For a lasting default, toggle thinking mode under `/config`, which writes `alwaysThinkingEnabled` to `~/.claude/settings.json`. From the environment, set `MAX_THINKING_TOKENS=0`. On third-party providers such as Amazon Bedrock, models with adaptive reasoning may still think. The feature these controls govern is extended thinking.